"Go ahead and file these," says the owner of a print shop, after looking over how a stack of bills has been categorized. She has not decided yet how much cash should leave the account this week.

Under the ap-processor skill in Anthropic's Small Business plugin, approving how bills are coded and approving payment are separate decisions. An owner who agreed to file bills, it says, has not agreed to move USD 22,000. Claude is told to stage the bills as unpaid and ask separately, as in the skill's good example:

```
19 bills staged in QuickBooks, USD 41,208, all as unpaid.
Separately: 11 of them are due or discountable this week, USD 22,140.
Want me to build that payment run?
```

The bad example stages 19 bills and schedules the run for Thursday. According to the skill, one such mistake ends the trust that makes the rest of the plugin useful.